**Decision guide: reading the four Plugins errors in the Claude API**

The Claude API's organization Plugins resource defines four named errors. Each has an HTTP status, an `error_code` and a `details` object that repeats the `error_code` and carries one or two IDs. Two of the errors share status 409, so the `error_code` is the value that tells them apart.

| `error_code` | HTTP status | ID fields in `details` |
|---|---|---|
| `scan_failed` | 400 | `plugin_version_id` |
| `plugin_name_taken` | 409 | `plugin_id` (optional string or null) |
| `scan_pending` | 409 | `plugin_version_id` |
| `registration_pending` | 503 | `plugin_id`, `plugin_version_id` |

**If the code is `scan_failed`:** the Plugin version named in `plugin_version_id` did not pass its content scan. That version cannot be served.

**If the code is `scan_pending`:** the content scan of the version in `plugin_version_id` has not finished running. Retry the request once the scan finishes.

**If the code is `plugin_name_taken`:** the plugin marketplace already holds the name. The `plugin_id` field points to the Plugin holding it, but the field can be absent, so error-handling code should not assume a value.

**If the code is `registration_pending`:** the Plugin version was stored, yet it is not usable in claude.ai at this point. Both `plugin_id` and `plugin_version_id` are supplied to identify what was stored.

The two scan errors describe different stages of a content scan: `scan_pending` reports a scan in progress, while `scan_failed` reports a version that did not pass.